Delivery Hero is a delivery company founded in 2011 that connects customers with restaurants, grocery stores and shops through local brands. A Claude customer case study, "How Delivery Hero's agent merges 100+ pull requests a day with Claude," says the company operates in about 65 countries and that its global group of brands processes over 11 million orders daily. The case study files Delivery Hero under the Claude Platform as a large company in the software industry, located in EMEA, with Google named as the partner.